`session.ID`, from the object that `client.Beta.Sessions.Create` returns in C#, completes the trace link for a Claude Managed Agents (beta) session. Interpolating it into the `platform.claude.com` address lets an application print the link to its console. The path segment `default` refers to the Default workspace. If the API key is not in that workspace, replace `default` with the workspace ID.

```csharp
Console.WriteLine($"Trace: https://platform.claude.com/workspaces/default/agents/sessions/{session.ID}");
```